**Q: Inherited a codebase. The Claude fallback middleware is installed, refusals reach users anyway, and there are no errors. First thing to check?**

Search for the call sites and see which Messages method they use. Client-side fallback is a beta feature in which SDK middleware retries a refused request on models you list, and it acts only on the beta Messages method, for example:

```
client.beta.messages.create
```

A call made outside the beta namespace passes through the middleware untouched, so its refusal comes back with no retry. Move those calls to the beta method. If they already use it, look at the fallback list next, because an empty list turns the middleware off.